Pane shortcuts in the Claude Desktop Code tab, using macOS keys:

- Cmd+Shift+D toggles the diff pane.
- Cmd+Shift+B toggles the Browser pane.
- Cmd+Shift+S selects an element in the Browser.
- ``Ctrl+` `` toggles the terminal pane.
- `Cmd+\` closes the focused pane.
- Cmd+; opens a side chat.

Windows and Linux users press Ctrl wherever Cmd appears. The terminal shortcut already starts with Ctrl, so it is the same on every platform.